**Jamf and Claude: three tasks compared with the earlier method**

Anthropic's case study of Jamf, a company that manages and secures Apple devices for more than 70,000 customers, describes several tasks done after Jamf rolled out Claude Enterprise to its workforce. The table sets each one beside the route it replaced.

| Task | Without Claude | With Claude |
|---|---|---|
| Interactive department scorecard | An engineering ticket and an estimated two to four weeks of development | Roughly eight hours, built by the AI program team |
| Communications package for a hardware refresh cycle policy change | Two to three business days and three review rounds | About four hours to draft, review, and finalize, with one review round |
| Dashboard of office patterns at each company location | A one-off tool that would never have cleared an engineering backlog | Built by the Facilities Director alone, with no technical assistance |

The scorecard is a self-contained HTML dashboard fed by Okta, the learning management system, usage reports, and Jira. When the case study was published, all 16 department leaders reviewed it weekly.

The hardware refresh figures come from Melissa Dunham, Jamf's Senior Director of Information Technology, who attributed the shorter review cycle to the quality of the output. On tools like the facilities dashboard, which supplied context for data-driven facilities decisions, she said: "Bespoke dashboard building for a specific question was impossible before."

Drafting speed also affected attitudes. According to the case study, communications drafting was the most common reason skeptical employees came around. People who had feared generic output changed position after watching a colleague use Claude to get a strong first draft that took minutes, instead of hours, to refine.